The LeanData MCP listing in the Claude marketplace gives six example prompts:

- “Take Jordan out of rotation while she’s on PTO next week.”
- “Why did the jane.doe@acme.com lead go to Alex?”
- “Copy West SMB as West Mid-Market and turn on weighting.”
- “Remove Sam from every round robin pool he’s in.”
- “List users with a broken calendar connection.”
- “Give me my booking link for the 30-minute intro meeting.”

Each is an everyday request written in plain language.